**My file watcher died while its script was still open**

*A `bash` call left a watcher running in the background, in a Claude Managed Agents cloud environment with async tools. It survived my interrupt earlier, then vanished on its own. What's the rule?*

Both observations fit the rules for async tools (beta, header `managed-agents-2026-04-01`). A process that a call leaves in the background can outlive the call's timeout or an interrupt, which explains why yours survived. It can also stop when the sandbox gets no calls for a few minutes, and an open script doesn't prevent that.

The watcher doesn't keep the thread `running` either. A thread can go idle while the process is still alive, so thread status tells you nothing about whether the watcher is up.